An afternoon goes missing at a bakery-supply wholesaler: the developer of its order-summary bot can't get the company's encryption key onto a Claude Platform workspace and suspects a typo somewhere in the setup. The workspace is one where Anthropic keeps no prompts or responses.

That retention setting is the cause. The workspace is on legacy zero data retention (Legacy ZDR), and customer-managed encryption keys (CMEK) can't share a workspace with it on Claude Platform. CMEK encrypts stored data, and under Legacy ZDR Anthropic doesn't store prompts or responses. Two kinds of workspace accept a key: one with **Standard data retention** (30 days), or one using Enterprise Frontier Safeguards (EFS), which is in beta. The developer needs to attach the key to one of those, knowing that data retention can't be turned off for a workspace after it has a key.